Product descriptions at a small outdoor-clothing company are written by one marketing manager, who does most of his drafting in Claude. Whenever copy needs another language, he leaves that workspace, and he worries that the company's particular way of speaking gets lost on the way. His question is whether translation can happen in the place where he writes.

LILT, a translation plugin in the Claude marketplace, is presented for this case. According to its listing, the plugin integrates "high-quality, guaranteed translation capabilities directly into your Claude instance," meaning the Claude setup that a user works in. LILT also says the plugin brings "your brand's unique context where you already work." Those quality and guarantee claims are LILT's own.

For the manager, the step is to visit https://claude.com/marketplace/plugins/lilt and choose "Add to Claude," which places LILT's translation inside the tool he drafts with.